Curative's contracting team had grown from 45 people to about 55 since the launch of Gwen, the health insurer's provider-contracting agent, as of Anthropic's November 10, 2026 article. Each person was about 2.5 times as productive. Team members pass cold outreach and paperwork to Gwen and take over warm leads by phone. Curative also pays the team on deals that Gwen closes, so people and agents share one target.